Tool search is not free, and on Claude Platform its cost is paid in time. The feature keeps tool definitions out of the context window until Claude asks for them, so looking up a tool takes one extra turn. That small amount of latency buys a large reduction in baseline context usage, since the definitions are no longer loaded upfront. The trade fits agents that have 10 or more tools, most of which are not needed on every turn.